# Four mistaken beliefs about the egress gateway, corrected

The egress gateway of self-hosted Claude Managed Agents is a proxy named `cma-egress`. It replaces the placeholder of an environment variable credential with the real secret as an agent's request leaves the sandbox.

**"Self-hosted setups can't use environment variable credentials."** The hosted guides do say that self-hosted sandboxes lack support for them, but the remark concerns the hosted service. Your own server takes these credentials, created just as the hosted guide to adding a credential shows, provided that the gateway is turned on. With the gateway off, which is the default, the server doesn't accept them.

**"The gateway finds the placeholder wherever it appears."** Substitution happens in request headers alone. A placeholder in a URL or a request body is never filled in, and unless you configure more headers, only `Authorization` is swapped.

**"Any program in the sandbox can use a listed host."** Sandboxes learn the gateway's location from `HTTPS_PROXY` and related variables, and the gateway is their only route to the internet. Java tools such as Maven and Gradle ignore those variables, and as a result they reach nothing.

**"Deleting `egress-ca.key` makes renewal impossible."** On Kubernetes, renewal builds a new certificate authority and a new gateway key, so the deleted file plays no part. Pick a time when no session runs. Repeat the whole installation step that creates the certificate authority and the gateway key, appending `--dry-run=client -o yaml | kubectl apply -f -` to each of the four lines that run `kubectl create`. Afterward, restart the servers and the gateway:

```bash
kubectl -n cma-server rollout restart deployment -l anthropic.com/role=server
kubectl -n cma rollout restart deployment/cma-egress
```